**Our own Entra app for the Claude Office add-in was working, and I granted admin consent when I set it up. Then I added another API permission, and now sign-in returns AADSTS65001. Am I right that I need to grant consent a second time?**

Yes. `AADSTS65001` means consent is required, and the claude-for-msft-365-install plugin's Entra app guide gives two causes. Either *Grant admin consent* was never clicked, or a permission was added after consent was granted. Yours is the second case, and the fix is to re-grant. Open the app registration, go to *API permissions*, and choose **Grant admin consent for** your tenant. Without admin consent, every user sees a consent prompt, or is blocked if user consent is disabled.